**Do I have to write my own pagination loop to find one rule among a Claude Tag Bundle's domain entries in Python?**

The SDK handles it. Iterating over `list` goes through the paginated results, newest first, and fetches more pages as needed. Pass an `apr_` ID from that output to `retrieve`, with the Bundle as `bundle_id`, to read a single allow or block entry:

```python
client = anthropic.Anthropic()

for domain in client.beta.organization.claude_tag.bundles.domains.list(
    "capp_011CZkZjLP1cWxj5EtMmdgbq"
):
    print(domain.id, domain.match.hosts)

domain = client.beta.organization.claude_tag.bundles.domains.retrieve(
    "apr_01Tk7mWb4XcQ9dF2yLs8Vn3e",
    bundle_id="capp_011CZkZjLP1cWxj5EtMmdgbq",
)
print(domain.match.hosts)
```

Hosts that credentials allow won't appear in the list. Reading requires `read:claude_tag` on an Enterprise Admin API key, and the Claude Tag API is in beta for Claude Enterprise organizations only.